**Onboarding note for a new teammate: how our Java service gives a Claude agent code to work on**

Our service uses Claude Managed Agents through the Java SDK (`com.anthropic:anthropic-java`), where the calls sit under `client.beta()`. An *agent* holds the model, system prompt and tools. It is created once during setup and afterwards referenced by ID, never created in the request path. A *session* refers to that existing agent and to an environment.

Code from GitHub reaches a session as a *session resource*. You declare the repository inside `SessionCreateParams`, and it is mounted when `client.beta().sessions().create(...)` creates the session:

```java
var session = client.beta().sessions().create(SessionCreateParams.builder()
    .agent(agent.id())
    .environmentId(environment.id())
    .asyncTools(BetaManagedAgentsSessionAsyncToolsEnabledParams.builder().build())
    .addVaultId(vault.id())
    .addResource(BetaManagedAgentsGitHubRepositoryResourceParams.builder()
        .url("https://github.com/org/repo")
        .mountPath("/workspace/repo")
        .authorizationToken("ghp_your_github_token")
        .build())
    .build());
```

Look at the inner builder first. `BetaManagedAgentsGitHubRepositoryResourceParams.builder()` takes three calls, and each answers one question. Which repository is it? `.url(...)` answers that. Where is it mounted? `.mountPath(...)` gives the location. Which GitHub token goes with it? `.authorizationToken(...)` supplies it.

For the mount location we copy the habit of Anthropic's Java examples, which use a directory under `/workspace` carrying the repository's name. That is why `org/repo` lands at `/workspace/repo` above.

The outer builder also has `.addVaultId(vault.id())`. A *vault* is a store for credentials, created with `client.beta().vaults().create(...)`, and it holds the GitHub MCP credential, the credential for GitHub's MCP server. Attaching the vault and mounting the repository happen in the same `SessionCreateParams` builder, so one `create` call handles both.